Before approving a pilot, Anneke, a product manager at a software company, wants a real figure for what a small ticket-handling agent consumes when nothing trims its conversation.

The Claude Cookbook tutorial "Automatic context compaction" (November 24, 2025) recorded one. Its agent ran on `claude-sonnet-4-6` through the Anthropic Python SDK's beta tool runner, the helper that loops through tool calls, with `max_tokens=4096` and no `compaction_control`, the parameter that summarizes history past a threshold. Processing 5 support tickets at 7 steps each took 37 turns. The run used 204,416 cumulative input tokens and 4,422 output tokens, 208,838 tokens in total.

The input figure is a sum across all turns; the largest single turn took in 9,475 tokens. Anneke's developers can get comparable totals for their own queue by adding up `message.usage.input_tokens` and `message.usage.output_tokens` on each turn.